**Q: Here's something odd. On `anthropic` v1 for Python, my type checker complains about `temperature` inside my batch request params, yet the code runs without the `TypeError` I get from `messages.create()`. Which one should I believe?**

Both are behaving as designed. Version 1 of the Anthropic Python SDK dropped the deprecated parameters `temperature`, `top_p`, `top_k` and `output_format` from the per-request `params` of `messages.batches.create()` as well. Enforcement is different there, though: only a type checker flags the key, and the SDK still forwards it at runtime.

So a clean run doesn't show that your batch params are migrated. Remove the sampling keys for current models, which don't use them; for an older model that still honours them, the `params` dict is where they belong. Replace `output_format` with `output_config={"format": {...}}`.